**Process steps: when to add them to a Claude prompt**

Process steps are specific steps for Claude to follow. Claude Academy's Claude with Amazon Bedrock course advises considering them in four situations:

- Troubleshooting hard problems
- Decision making
- Critical thinking
- Any time you want to force Claude to consider a "wider" view

For most other prompts, quality guidelines, which list the qualities that the output should have, work well.